**User-chosen values and grant validation**

Users of a self-hosted Claude Managed Agents deployment create their own agents, and they pick which MCP server, which scope and which tenant (the `aud_tenant` value) an agent asks for. Since those choices sit with users, an OAuth authorization server can't skip validation for a deployment that it trusts. Every check applies to each request that carries a workload authorization grant, the signed JWT that the deployment exchanges for an access token.